Reading comes ahead of credentials and ahead of any connection work when you want Claude to use a third party's tools through the Anthropic MCP connector API. The material to read is the documentation for the particular server you have picked, since connection instructions are specific to each server. That review is the first of three steps for connecting to a remote MCP server, and you should pick only a server you trust.